Where does the deserialized struct end up after a structured outputs call from Rust? Take an `Order` type with `product: String` and `price: f64`, deriving both `serde::Deserialize` and `schemars::JsonSchema`. Sending a Claude API request with `parse::<Order>()` in the beta Anthropic Rust SDK, which needs the `schemars` Cargo feature, returns a reply that stores the value in its `parsed_output` field. Applying `?` to that field yields the `Order`:

```rust
let reply = client.messages().parse::<Order>(params).await?;
let Order { product, price } = reply.parsed_output?;
println!("{product}: ${price}");
```